`workspace_id` is the only path parameter of the List Workspace Members endpoint, a beta organization endpoint of the Claude API. Its type is string, and its value is the ID of the Workspace whose members should be returned. It fills the placeholder in the route:

```
GET /v1/organizations/workspaces/{workspace_id}/members
```

The other documented inputs are optional query parameters for pagination and an optional version header.